Ending a stdio connection is not reserved for the client in the Model Context Protocol (MCP). A server subprocess that wants to stop has an option of its own, made of two actions: it closes the output stream that leads to the client, and it exits. Specification version 2026-07-28 allows this at the MAY level as the way for a stdio server to initiate shutdown.